**Common fields of compliance activity objects**

`type`, `actor`, `id`, `created_at`, `organization_id` and `organization_uuid` are shared by activity objects that the Compliance API returns from GET `/v1/compliance/activities`, such as `IntegrationUserDisconnected`, `UserLoggedOut` and `MagicLinkLoginSucceeded`. `type` names the kind of activity, for example `user_logged_out`. `actor` is required and takes one of several forms, including `APIActor`, `UserActor` and `UnauthenticatedUserActor`. `id` and `created_at` are optional strings. `organization_id` and `organization_uuid` are optional strings that can also be null.